A web developer at a real estate agency has added Zoom meetings to the virtual tour page. The site already sends headers limiting where scripts and connections may come from, and he needs them to let the meeting through.

Those are Content Security Policy (CSP) headers, and a site that uses them must configure them to allow the Zoom Meeting SDK for Web. The browser support reference in the partner-built Zoom plugin for Claude, in anthropics/knowledge-work-plugins, gives this policy:

```
Content-Security-Policy: 
  default-src 'self';
  base-uri 'self';
  worker-src blob:;
  style-src 'self' 'unsafe-inline';
  script-src 'self' 'unsafe-inline' 'unsafe-eval' https://zoom.us *.zoom.us dmogdx0jrul3u.cloudfront.net blob:;
  connect-src 'self' https://zoom.us https://*.zoom.us wss://*.zoom.us;
  img-src 'self' https:;
  media-src 'self' https:;
  font-src 'self' https:;
```

He compares it directive by directive with his own header, adding the missing `wss://*.zoom.us` and `worker-src blob:` entries.